Three tools appear on the Trivago listing in the Claude marketplace on claude.com. Two have names ending in "search": `trivago-accommodation-search` and `trivago-accommodation-radius-search`. The third is called `trivago-destination-price-trends`. Together they make up the tool set of the trivago MCP server, which lets users look for hotels and other accommodations by travel dates and location.